A home care aide hears that a workers' organization has launched an AI tool, and she is skeptical. She wants to know whether people like her could actually have stopped it, or whether leadership made the call alone.

Ai-jen Poo, Co-founder and President of the National Domestic Workers Alliance (NDWA), addressed that point when Anthropic interviewed her about Ask Aya, NDWA's AI support tool built on Claude. "My bosses are all domestic workers, elected from our affiliates. If they say no AI, it's no AI," she said. Poo explained where that authority comes from. Members of NDWA's worker councils are elected from the membership, so a person has to run in order to represent the broader group of workers. NDWA's board of directors is also elected from the membership.